**I want to show users why the work was sent back or accepted. Which field holds the grader's comments?** I'm using outcomes in Claude Managed Agents.

Read `explanation` on the `span.outcome_evaluation_end` event. In Managed Agents (beta), the grader that scores the deliverable against your rubric puts its written feedback there, summarizing which criteria passed or failed. A passing run might begin "All 12 criteria met: ...".

The grader's internal reasoning stays hidden while it works. During that time you receive only heartbeats, which tell you the grader is active and contain no commentary:

```json
{
  "type": "span.outcome_evaluation_ongoing",
  "id": "sevt_01ghi...",
  "outcome_id": "outc_01a...",
  "iteration": 0,
  "processed_at": "2026-03-25T14:02:10Z"
}
```

Besides `type`, the heartbeat holds just `id`, `outcome_id`, `iteration` and `processed_at`.